**Keeping access and dashboards in order**

Dmitri administers analytics for a chain of car dealerships. Store managers have different access to the company's data than head-office staff do, and dashboards are piling up in many places. Before he lets people ask data questions through Claude, he wants to know whose access a query uses and where the dashboards end up.

Omni Analytics, an AI analytics platform powered by Claude and listed in the Claude Marketplace, says it has built-in security and content management. On access, Omni states that every query runs with the user permissions defined in the organization's data model, so a store manager's question runs with that manager's permissions. On content, dashboards and apps imported to Omni can be centrally managed. Central management, as Omni describes it, covers the dashboards and apps that Dmitri's staff import to Omni.